`--cert-duration` sets the validity period of the server certificate issued by the setup component for MCP tunnels on Claude Platform (research preview). The server certificate is the one that the tunnel proxy presents during inner TLS. Both `setup init` and `setup renew-cert` accept the flag, and in both commands it defaults to `2160h`, which is 90 days.